A landscaping firm's cost allocation script sends every Claude Enterprise cloud session with blank labels into an "unassigned" bucket. That bucket keeps growing with work everyone knows belongs to a project.

Blank doesn't mean untagged. Both Compliance API remote session endpoints return a `tags` object, and a session with no tags has `{}`. The same `{}` can also appear in cases such as these:

* The session is in a project.
* It is stored under a customer-managed encryption key.
* Its organization isn't eligible for tags.

The script reads transcripts from `GET /v1/compliance/apps/sessions/remote/{session_id}/messages`, and in that response `claude_project_id` is always `null`, so it can't reveal project membership. When `session.tags` is `{}`, the script should look the session up in `GET /v1/compliance/apps/sessions/remote`, where `claude_project_id` shows whether it is in a project, before choosing a bucket.